**Concurrent-batch misses in Claude prompt caching**

A concurrent-batch miss is a prompt cache miss that occurs among requests processed at the same time in a batch on the Claude API. It is not a cache breaker, meaning a cause that spoils the cache, such as dynamic content above the breakpoint, so it does not call for a repair. The same restraint applies more widely: a prompt cache that already shows good read rates needs no further work during a cost optimization pass.